The Claude web search tool is eligible for Zero Data Retention (ZDR), with restrictions that apply to Covered Models. Eligibility also varies by version. By default, `web_search_20260209` and later are not eligible for Legacy ZDR, EFS ZDR or HIPAA readiness, and the reason is that they use dynamic filtering, which filters results through code execution. Dynamic filtering is turned off by this tool setting:

```json
{"type": "web_search_20260209", "name": "web_search", "allowed_callers": ["direct"]}
```